Two numbers defined the waits to beat in the Claude Cookbook's latency guide (November 2, 2026): 0.70s to the first visible token at the 90th percentile, and 6.1s per task at the median. The same run showed 0.56s median to the first visible token, 11.3s per task at the 90th percentile, 99.0% accuracy, and per-task averages of 3.5 calls, 861 output tokens, and about $0.25. Tools were simulated, and timings vary with service conditions. All of these figures came from Claude Opus 5.5 at medium effort, running 154 insurance tasks on the Claude API with no latency lever applied.